**Q: I've spent days trying to work out the one best way to chunk documents before writing any code for my Claude on Vertex AI RAG app. Which strategy is the definitive winner?**

No single strategy wins everywhere. Choosing how to chunk, meaning how to break documents into retrievable pieces for RAG (Retrieval Augmented Generation), depends entirely on your specific use case and is often an iterative process:

1. Start with a simple approach, such as character-based chunking with overlap.
2. Test it with your specific documents and use cases.
3. Refine it based on the results.

The best chunking strategy is the one that works reliably for your particular data and requirements, and testing on your own documents is how you find it.